**Q: Our chat feature and our nightly summarization job share one Claude API key. Can I just divide the total bill by total tasks and optimize that number?**

No. Those are two traffic classes, meaning distinct workloads, and sharing a key does not merge them. "Cost per task" has no meaning when blended across classes, because the average describes neither a chat task nor a nightly task. In the `/claude-api cost-optimize` workflow, the distinct classes are noted while setting scope, and three later activities run separately for each: the cost profile, the ranking of cost levers, and every validation. Your interactive path gets its own profile, ranking and checks, and the nightly job gets another set.